Existing connections can stay up for a few minutes after a leaked credential is withdrawn from a Claude Enterprise MCP tunnel, and this doesn't mean that the withdrawal failed. Normally those connections are gone within about 5 minutes, though an outage of Anthropic's token check stretches the limit to 1 hour. Any attempt to start a fresh connection with the same credential is blocked from the start. This is how a connect token behaves after an Owner selects **Revoke** in its three-dot menu under **Connect tokens**.